`betas=["message-threads-2026-08-12"]` switches on message threads for an ordinary SDK `create` call. Message threads are a beta of the Claude Messages API in which the server briefly keeps the conversation. The cURL equivalent puts the same value in the `anthropic-beta` header. Setting it once isn't enough: the first request (create) and each later one (continue) carry the beta together with a `thread` field. In Python:

```python
client.beta.messages.create(
    model="claude-opus-5-6", max_tokens=16000,
    messages=[{"role": "user", "content": "Hi! I have a question about an order."}],
    thread={"type": "create"},
    betas=["message-threads-2026-08-12"],
)
```